**How to save "nothing" under Cowork Content capture**

*Q: I'd like our organization's Content capture choice to be empty on purpose. The boxes are already unticked and we've never saved anything, so what do I actually click?*

Click **Save with none selected**. It's under **Monitoring** in **Organization settings > Data and privacy**, and it's meant for organizations that see the checkboxes but have no saved selection. It shows once your other changes are saved. An organization that already has a saved selection clears every **Content capture** checkbox and saves.

Afterward, new chats and new Cowork sessions that follow the checkboxes carry no content in their OpenTelemetry events. Chats and sessions that already started can carry content for longer.